A senior engineer, Dmitri, is reading a colleague's change to Anthropic's Python SDK. To understand how one object gets its values, he has to jump to a separate function that works them out, then jump back to the class. That function is never used for anything else.

The CLAUDE.md guide in anthropics/anthropic-sdk-python addresses this pattern. Logic that only ever builds one object goes in that object's `__init__`, not in a separate `resolve_*()` function. The stated reason is short: "Less indirection is the point."

The rule has one condition. It does not apply when something rebuilds instances elsewhere. Dmitri therefore searches for any other code that rebuilds instances of the class. Finding none, he asks his colleague to move the logic into `__init__` and delete the separate function.